An insurance company developer brings her work laptop to Agent Battle, and setup stops while fetching the packages for the Minecraft bot. The message reads `npm install (bot) failed`. Agent Battle is the workshop in the anthropics/cwc-workshops repository where a Claude Managed Agent controls that bot.

According to the playbook in the `/cwc-setup` Claude Code command, the likely cause is a corporate npm registry. The remedy removes `node_modules` and `package-lock.json` from the `bot` directory and installs again with the registry set explicitly to `https://registry.npmjs.org`, all in one line:

```bash
(cd bot && rm -rf node_modules package-lock.json && npm install --registry=https://registry.npmjs.org)
```

After that, `./setup.sh` is run again. Repeating it is fine, since the script is idempotent, and Claude's instructions are to keep re-running it after each fix until `▸ ready` appears.